**A teammate told me that adding MCP servers to Claude Code means the whole app sits there until they finish starting. Isn't that how it works?**

Your teammate is describing behavior that was changed. In Claude Code 0.2.41, dated April 2, 2025, MCP server startup stopped blocking the app from starting up. MCP (Model Context Protocol) servers are the servers you add to Claude Code with commands such as `claude mcp add`. After that release, the app no longer had to hold its own launch while those servers were starting.

Version 0.2.41 made one other MCP startup change: the server startup timeout became configurable with the `MCP_TIMEOUT` environment variable. If you want to confirm which version you are running, use `claude --version`.